To give a Claude Tag Bundle a Google service account key for `storage.googleapis.com` from Python, read the JSON key file as text, place it in `auth` with a scope, and pass the Bundle ID ahead of the keyword arguments. The returned object exposes `credential.id`. In the beta Claude Tag API for Claude Enterprise organizations, the Python SDK method is the Bundle credentials `create` call:

```python
from pathlib import Path
import anthropic

client = anthropic.Anthropic()
key_text = Path("service-account-key.json").read_text()

credential = client.beta.organization.claude_tag.bundles.credentials.create(
    "capp_011CZkZjLP1cWxj5EtMmdgbq",
    display_name="Cloud Storage reports",
    allowed_hosts=["storage.googleapis.com"],
    auth={
        "type": "gcp_service_account_key",
        "key": key_text,
        "scope": "https://www.googleapis.com/auth/devstorage.read_only",
    },
)
print(credential.id)
```